**Q: My friend deleted her Claude account on an iPhone by tapping Settings, then Profile. Are the steps identical on my Android phone?**

They differ. In Claude for Android, use this path:

1. Open the Claude app and tap the menu button in the upper left corner.
2. Tap your initials in the lower left corner.
3. Tap "Profile."
4. Under Account Actions, tap "Delete Account."
5. Tap "I Understand" to confirm.

The confirmation button on Android reads "I Understand," while Claude for iOS uses "Delete." Deletion is permanent, so export any data you want on web or desktop first. Pro and Max subscribers should cancel and wait for the subscription to lapse before deleting.